**Finding out who is blocked by a spend limit**

An admin who wants to know which users a Claude apps gateway's spend limit is stopping at the moment can look it up in Claude Desktop 20.10192.0 or later, as long as the gateway's version supports this. The app displays the number of users currently blocked, and clicking it brings up the list. Both are on the **Apps gateway admin** page.